Entity Clarification is a part of the Domain Reference File Template in the data-context-extractor skill of Anthropic's Data Analyst plugin. It handles business terms that have more than one meaning by listing every meaning with its definition, its table and its ID field:

```markdown
**"[AMBIGUOUS_TERM]" can mean:**
- **[MEANING_1]**: [DEFINITION] ([TABLE]: [ID_FIELD])
- **[MEANING_2]**: [DEFINITION] ([TABLE]: [ID_FIELD])

Always clarify which one before querying.
```

The final line is fixed text, so it carries into each reference file made from the template.